Requests made for one client of Olu's legal-drafting tool began failing this morning with HTTP status 400, while every other client works. One failing request never mentions the client's ID, which puzzles him.

The Claude API returns the error code `user_profile_not_found`, with HTTP status 400, when a request depends on a user profile that does not exist in the organization or is no longer active. A user profile is the record a platform registers for an end customer. The error's `details` also carry `error_code: "user_profile_not_found"`.

A request can depend on a profile in two ways. It can name the profile by ID, or it can name a resource that is bound to the profile, such as an External Key. The second way fits a request with no ID in it. Olu should check both the IDs he sends and the profiles to which his named resources are bound.